**Q: Can the summary block at the top of a `k12-check-for-understanding` teacher guide list its fields in any order?**

No. In Anthropic's `k12-check-for-understanding` skill, that summary is called the meta block, and it has six rows in a fixed order:

1. Standard: the CCSS code plus the verbatim standard language from the retrieval
2. Grade
3. Rigor: Conceptual, Procedural, Application or Mixed
4. Learning goal
5. Prerequisite standards: 1–3 codes, each with a short gist
6. Leads to: 1–2 codes

Every row is one label/value pair of spans inside `<div class="meta">`, like this:

```html
<span class="meta-label">Grade</span>
<span class="meta-value">[Grade]</span>
```

The contents of the rows follow the skill's `references/math.md` file.